**Q: We're a university security group, not a company. Is "business" verification wrong for us in the Cyber Verification Program? We're on a Team plan and hoping for Red Team Access.**

Business is the right choice. In Anthropic's Cyber Verification Program (CVP), business verification applies to anyone applying for a company, nonprofit, university, government team, or other organization.

Your plan is the obstacle. An application for Red Team Access or Specialized Access must come from a Claude Console or Claude Enterprise organization, and a Team plan is eligible only for Defense Access. To pursue Red Team Access, the tier for authorized penetration testing and red teaming, apply from a Claude Console or Claude Enterprise organization. Make it the one where you'll use CVP, since approval doesn't carry over between organizations.